A first-year analyst at an investment bank has filled a market sizing slide with figures from three research firms and needs to credit them at the bottom, along with two caveats about what the numbers cover. She wants a layout that stays the same on every slide.

The pitch-deck skill in the Pitch Agent plugin of Anthropic's anthropics/financial-services GitHub repository, which populates PowerPoint pitch deck templates from source data, prescribes a two-line footnote:

```
Sources: [Source 1] (Year), [Source 2] (Year).
Notes: (1) [First note]; (2) [Second note].
```

Citations go on the first line, each with its year in parentheses and separated by commas. Numbered caveats go on the second, separated by semicolons. The skill's own example reads:

```
Sources: Grand View Research (2024), Mordor Intelligence (2024), Markets and Markets (2023).
Notes: (1) Excludes hardware revenue; (2) Includes both B2B and B2C segments.
```